**`session.status_running`, `agent.message` and `session.status_idle`**

These three event types form an example server-sent events stream from a Claude Managed Agents session (beta `managed-agents-2026-04-01`), read at `/v1/sessions/$SESSION_ID/events/stream`. `session.status_running` comes first. `agent.message` follows, with a `content` array of blocks such as `{"type":"text","text":"I'll review..."}`. `session.status_idle` comes last and carries a `stop_reason` object, here `{"type":"end_turn"}`.

```
event: session.status_running
data: {"type":"session.status_running","id":"sevt_...","processed_at":"..."}

event: agent.message
data: {"type":"agent.message","id":"sevt_...","content":[{"type":"text","text":"I'll review..."}],"processed_at":"..."}

event: session.status_idle
data: {"type":"session.status_idle","id":"sevt_...","stop_reason":{"type":"end_turn"},"processed_at":"..."}
```